A property-management company runs an agent that triages tenant maintenance requests. One request was routed to the wrong contractor overnight, and nobody was watching the live output. The developer wants to read back everything that happened in that run.

Claude Managed Agents (beta, header `managed-agents-2026-04-01`) communicates through events: messages you send, plus session, span and agent events that report state and progress. Opening a stream now would not help, because a stream delivers only events emitted after it opens. The list call retrieves the session's full event history instead. In the Python SDK:

```python
events = client.beta.sessions.events.list(session.id)
for event in events.data:
    print(f"[{event.type}] {event.processed_at}")
```

The events are in `events.data`. Each one carries fields such as `type` and `processed_at`, so this loop prints a line per event showing what kind it was and when it was processed.